**Worked Example: An Owner's Round of Commands in Claude for Small Business**

Consider the owner of a small company who has recently installed the Claude for Small Business plugin. All of her workflows are still in approval mode, where each one starts: Claude drafts and stages the work, and nothing sends, posts, or pays until she says so.

She begins with `/monday-brief` and reads one page holding cash, sales, pipeline, her calendar, and the single item that most needs her. Next comes `/marketing-monday`, which tells her what's working, what customers are saying, and what competitors changed.

Wanting new business, she runs `/grow-pipeline` and `/call-list`. These commands find prospects that look like her best customers, write outreach in her voice, and tell her who to call today. The outreach waits for her approval, since it touches customers.

Payroll is approaching, so she runs `/plan-payroll`. Claude checks that she will have the cash, chases overdue invoices, and gets the run ready, and she submits it herself. Bills, reorders, and quarterly taxes or 1099s have their own commands: `/pay-the-bills`, `/restock`, and `/tax-prep`. When the month's books need closing, `/close-month` reconciles them against her payment processors and writes the close packet for her accountant.

Inquiries also arrive while she is off work. `/speed-to-lead` answers new ones on nights and weekends with real meeting times and logs them to her CRM. Once she trusts that workflow, or any other, she can let it run on its own schedule.